**I've been drafting IC memos and company profiles by hand for years. Which slash commands in the Cowork finance plugins cover that, and is there one for finding deals?**

Three Skills from the financial services plugins fit, available in Cowork once the plugins are installed:

```
/one-pager [company]
/ic-memo [project name]
/source [criteria]
```

For a one-page company profile, run `/one-pager` with the company. An investment committee memo comes from `/ic-memo`, which takes the project name rather than a company. Deal sourcing is `/source`, which works from the criteria you supply. Substitute your own values for the bracketed text. Whatever these commands produce is AI-generated financial analysis and should always be reviewed by a qualified professional before it's used in decision-making.